Any item in an NDA screen that leaves the user uncertain should go to counsel for review, and the triage itself is a screening tool. Claude is instructed to state both points every time it triages a non-disclosure agreement. The requirement comes from `triage-nda`, a skill in the Legal plugin of Anthropic's knowledge-work-plugins repository, which also says that it assists with legal workflows but does not provide legal advice.